**Q: I'm new to Workload Identity Federation on Claude Platform and my token exchange is failing. Should I start by picking apart the JWT by hand?**

Open the authentication history page in the Claude Console first: https://platform.claude.com/keys/workload-identity?tab=history. Workload Identity Federation exchanges your identity provider's JWT for a short-lived Anthropic token, and this page lists recent exchange attempts. For each attempt you can see the issuer and the federation rule that Anthropic evaluated, the JWT claims that it inspected, and the validation step that failed. That usually identifies the problem well enough that decoding the token and comparing claims manually is unnecessary. Keep the manual checks for cases where you still need to debug from the JWT itself.